`cc-plugin-easel` requires macOS or Linux, and the Linux case excludes WSL. It is the charts mod built into Claude Code: a plugin that runs inside Claude Code and gives Claude a tool for drawing charts. If the name has no match when you search `/plugin`, the platform is one requirement to check. Others include signing in with a claude.ai subscription and running Claude Code v2.1.321 or later, or v2.1.326 or later for Team and Enterprise.